**Q: Once my document is embedded, I can throw the original text away, right? The vectors are what gets searched.**

Keep the text. In RAG (Retrieval-Augmented Generation), the search does compare embeddings, which are numerical vectors, but if the vector database holds nothing else, all you get back is arrays of numbers. Those aren't useful for generating a response. Store the original chunk text alongside each embedding, and you can immediately use the retrieved chunks as context for your language model.

The Claude Academy course "Claude with Amazon Bedrock" does this in Python by passing the chunk as metadata to its custom `VectorIndex` class:

```python
store = VectorIndex()

for embedding, chunk in zip(embeddings, chunks):
    store.add_vector(embedding, {"content": chunk})
```